**Legal wants a count of the agreements to read. We're after EFS plus the data controls for Anthropic's storage, so two documents and two acceptances?**

One acceptance covers the pair on Claude Platform. Enterprise Frontier Safeguards (EFS, in beta) and Enterprise Data Controls sit under shared terms, named the EFS and Enterprise Data Controls terms, and accepting them gives your organization both. For EFS, an Organization Admin accepts from the Programs page in the Claude Console after Anthropic confirms eligibility. Accepting gives EFS access only to organizations that don't process protected health information (PHI), and a Business Associate Agreement doesn't change that. Legal should also know that EFS is available under your agreement with Anthropic, such as the Commercial Terms of Service and the Service Specific Terms.